**Avoiding drift when editing a reference image with nano-banana-2**

Drift builds up in an edited reference image when the prompt repeats scene details that are already visible, because nano-banana-2 paints those details again. That is the observation behind a rule in the UGC video pipeline of the quickdesign plugin in anthropics/claude-plugins-community. Claude is told to leave the visible scene out and describe just the difference, such as "Now without the crystal in mouth — mouth is closed and relaxed". What must stay fixed is covered by a single identity-pinning sentence: "Same person, same outfit, same setting, same lighting, same props."